**Q: What has to hold for earlier reasoning in my retained turns to stay valid once I've compacted on the Claude API?**

With on-demand compaction (beta `compact-2026-09-04`), kept turns are those that remain after the `compaction` block. Their thinking verifies only when all three conditions hold:

- The model handling the request can read that thinking.
- Every compaction request since the thinking was produced ran on a model with preserved thinking, the feature that checks replayed thinking blocks against the conversation before them.
- `system` and `tools` stay what the compaction request had.

The third condition has one exception: a tool marked `defer_loading: true` that nothing has referenced. The `compaction` block itself can still be accepted when these conditions fail.